`tools` and `mcp_servers` hold a special place among the agent-configuration fields of a Claude Managed Agents (beta) session: no other field of that group can be edited after creation. The edit goes through `sessions.update()`, and the session status has to be `idle`, meaning the agent has stopped working and awaits input. `model`, `system` and `skills` are settled at creation. The session's `title`, `metadata` and `budget` are a separate matter, since each has its own session-update path.